How far down the Opus version numbers does support go for task budgets, the beta advisory token total that the Messages API accepts for agentic loops? On Microsoft Foundry (hosted on Azure) it stops at Claude Opus 4.8, which, like Claude Opus 5 and Claude Opus 5.5, works on all platforms that offer the feature. Every other supporting platform goes one step lower. The Claude API, Claude Platform on AWS, both Google Cloud offerings and Foundry hosted on Anthropic also include the lowest-numbered Opus model listed, Claude Opus 4.7.